`merchant-agent-core` (import name `merchant_agent`) is the base package of the merchant agent in anthropics/commerce-agents, containing the merchant types, `MerchantBackend`, prompt, tool contracts, change guardrails, gates and executor. Beside it, `merchant-agent-runtime` (`merchant_agent_runtime`) has `MerchantAgent` and the analysis delegate on the Messages API, and `merchant-agent-sdk` (`merchant_agent_sdk`) runs the agent on the Agent SDK with an approving console. For Managed Agents, `merchant-agent/managed-agents/` holds a manifest, a merchant MCP server and a scheduled digest.